A Cowork scheduled task and the remote sessions where its cloud runs take place share one owner. In the Compliance API (Claude Enterprise only), a task that a user created in Cowork therefore produces user-owned sessions, which a `user_ids[]` filter naming that user will match on `GET /v1/compliance/apps/sessions/remote`. Some runs open a new session and others continue an existing one. For a continued session, `created_at` records when the session began and says nothing of when the later run happened.